Many conversations with a Claude model mix easy turns with demanding ones. A developer may want the model to work harder on the demanding turns alone, and to do so without breaking the prompt cache that holds the conversation's prefix. The Claude API supports this through per-message effort. The level goes up for a hard user turn and need not be high for the routine ones, and the cached prefix survives the change.